A program officer at a foundation is preparing a briefing on how community lenders actually use AI, and she wants one concrete case with a clear status for each tool. Pacific Community Ventures (PCV), a Bay Area community development financial institution that lends to small business owners overlooked by traditional banks, offers one. PCV uses Claude across its work. At one end is a voice survey tool that gathers candid feedback from workers. At the other is an underwriting co-pilot, a tool to assist the staff who assess loan applications. The co-pilot was in early development when Chief Data Officer Sachi Shenoy and CEO and President Bulbul Gupta sat down with Anthropic in June 2026, so the briefing should describe it as unfinished as of that date.